If per-team token figures for a Claude Enterprise organization add up to more than the organization total, overlapping membership explains it. Someone who belongs to two RBAC groups is counted in full under both, so summing the named groups counts that usage twice. Repeating the identical request with `group_by[]` removed yields the true total. This happens when the legacy `GET /v1/organizations/analytics/user_usage_report` endpoint, which requires the `read:analytics` scope, is grouped by `rbac_group_id`.